**Q: We store each skill version's Unix timestamp and show `DisplayTitle` in our admin screen. Both broke in the beta Skills client for C#. What are the new names?**

All of this comes from version 12.44.0 (2026-08-27) of the Anthropic C# SDK, which changed the types used by `client.Beta.Skills`:

- `DisplayTitle` became `DisplayName` on `BetaSkill`, the Skill object, and also on `SkillCreateParams`.
- `LatestVersion` became `LatestVersionID` on `BetaSkill`.
- `BetaSkillVersion` became addressed by its `ID`, a value of the form `skver_…`.

The Unix-timestamp `Version` property on skill versions was removed rather than renamed. Code that identified a version by timestamp should store and use the `skver_…` `ID` instead.